**Q: I'm pretty new to Terraform and keep expecting to need a long block of settings. A teammate said turning on Anthropic's Compliance API only takes one argument inside the resource. Is that really all of it?**

Your teammate is right. The documented example for the Anthropic Terraform provider turns on the Compliance API with this block:

```terraform
resource "anthropic_compliance_settings" "example_compliance_settings" {
  state = { enabled = {} }
}
```

The first quoted string, `anthropic_compliance_settings`, is the resource type, and the second, `example_compliance_settings`, is the name that the example gives the resource. Inside, `state` is the one required argument. Setting it to `{ enabled = {} }` turns the Compliance API on for the organization, and the inner braces are empty because `enabled` has no fields to fill in.